Someone preparing Instagram posts with Claude may need help across many stages: a brief for a static feed post, a single-image design, a carousel storyboard, a caption, an educational or product post, an offer, social proof, brand voice, an accessibility check, or a publishing handoff that is ready for approval. A set of 12 Agent Skills covering those areas, by its listing's description, is offered in the Claude marketplace on claude.com as the plugin Instagram Posts Skills - Automations.app.